**Lecture notes: what Centralized Management changes for Claude admin keys**

*The baseline.* Several Claude organizations can sit under one parent organization. An Enterprise Admin API key created in claude.ai stops at the boundary of the organization where it was made. A program that works with four sibling organizations therefore carries four keys. One exception applies: existing keys from claude.ai or the Claude Console that already work across all organizations keep that access.

*Wider keys.* A new key that covers every organization under the parent becomes possible when two things are true together. The parent is enrolled in Centralized Management, and a Claude Enterprise organization is among those it includes. If either is false, the baseline holds. These keys have their own home: https://admin.claude.com/api-keys, under **Identity and access**, is where they are created and deleted.

*Usage and cost for the whole parent.* This report needs a parent-level key with the `read:analytics` scope. On the admin.claude.com API keys page, click **Create key**, name the key, and select that scope. It exists only with Centralized Management, and at least one organization under the parent has to be on the Claude Enterprise plan.

*Roles at the parent level.* The scopes determine the role:

- Group scopes only: a parent organization owner or admin can create and delete the key.
- `read:analytics` at the parent level: a parent organization owner or admin creates it.
- Compliance API scopes: the parent organization owner role is required, and the admin role isn't enough.

*Point to remember for the exam.* Enrollment alone doesn't qualify a parent that has no Claude Enterprise organization.